**`prefix_mismatch_behavior: "drop_block"`**

`thinking.block_binding.prefix_mismatch_behavior` is a Claude API setting under beta `thinking-binding-controls-2026-08-01`. Its value `"drop_block"` lets a request remove the beta advisor tool, or change its `model` or `caching`, mid-conversation without a 400 from the history-editing check. That check is enforced for every account on Claude Opus 5.6, Claude Sonnet 5.6, Claude Fable 5.2 and Claude Mythos 5.2. The value is required on the request that makes the edit and on every later request. This fragment shows only the relevant path:

```json
{"thinking": {"block_binding": {"prefix_mismatch_behavior": "drop_block"}}}
```